Picking focus cases for the next hill-climbing round on a Claude-powered app involves seeing how cases moved over earlier rounds, and only train cases may be looked at. Movement on test cases belongs to the held-out signal, which leaks if it feeds back into a proposal. Two measures guard against this. The analyzer subagent's prompt forbids any reference to test cases, and the score history it reads is cut down to the train rows of `trajectory/scores.tsv`.